**Q: My MCP tool shouldn't finish a deployment until a person signs off. Can MCP handle a pause for approval?**

Yes. Human-in-the-loop workflows are one of the cases that MCP Tasks, the Model Context Protocol extension for long-running operations, suits well. That covers approval gates, review steps, and any operation that stops to wait for a user's confirmation.

When the work reaches the approval point, the task moves to the `input_required` status. The client sees this while polling with `tasks/get`, presents the request to the user, and returns the answer through `tasks/update`. No connection has to be held open while the person decides.